**Q: `IP validation failed` in the MCP tunnel proxy. Can I just switch the validation off?**

No, keep IP validation on. For an MCP tunnel in Claude Enterprise, the fix begins with finding the address that the MCP server's hostname resolves to. Run this on the proxy's host or, on Helm, from a pod in the cluster, using your server's hostname:

```bash
dig +short docs-mcp.example.corp
```

If the result is a legitimate address for your server, allow another address range so that the proxy accepts it, and apply the change. If you can't confirm that the address is legitimate, don't allow its range.